**Q: Python: how do I see what's in a Managed Agents memory store?**

Call the list method with the store's ID and loop over `page.data`:

```python
page = client.beta.memory_stores.memories.list(
    store.id,
    path_prefix="/",
)
for item in page.data:
    print(item.type, item.path)
```

Here `store` is a memory store, the beta Claude Managed Agents resource holding text documents that persist across sessions. Every returned item has a `type` and a `path`. Passing `path_prefix="/"` scopes the list to the store's root, and leaving out `depth` covers the whole subtree. Results arrive in a stable order that the server defines. The underlying endpoint is `GET /v1/memory_stores/{memory_store_id}/memories`. To get the full content of one memory, fetch it with `client.beta.memory_stores.memories.retrieve`.